Up to 100 saved records go into an unfiltered Common Room segment with each `commonroom_update_object` call. That route applies when the seller's criteria can't be expressed as Common Room filters. If they can, Claude offers a filter-based segment, whose membership keeps up as companies begin or cease to match, and builds it with `commonroom_create_segment`. The choice between the two is defined in the prospect skill of the partner-built Common Room plugin.